**Code review: a teammate bumped `max_tokens` from 20000 to 30000**

*The pull request changes only that number in our `client.beta.messages.create` call (Anthropic Python SDK). Safe to approve?*

Not as a one-line change. The Anthropic Python SDK requires streaming when `max_tokens` is above roughly 21k, and 30000 crosses that line. The value 20000 is chosen for non-streaming Claude Messages API calls that want as much output as possible precisely because it sits just under the threshold:

```python
response = client.beta.messages.create(
    model="claude-opus-5-6",
    messages=[{"role": "user", "content": prompt}],
    max_tokens=20000,  # Python SDK requires streaming for max_tokens above ~21k
)
```

Ask your teammate either to keep 20000 or to move the call to `client.messages.stream(...)`. Streaming changes one more thing in the code: the stop reason arrives in the `message_delta` event.